**MCP resources are app-controlled**

Resources are one of the three core primitives of a Model Context Protocol (MCP) server, together with tools and prompts. Your application code controls them: the app decides when to fetch resource data and how that data is used. The typical purposes are supplying the app's user interface (UI) and adding context to conversations with Claude. This sets resources apart from tools, which Claude controls, and from prompts, which users control.